Expected value, break-even, how much the sample can tell, and the one variable that flips the decision are the four subjects named in one Claude marketplace listing on claude.com. That listing puts them under a single instruction, "Run the numbers before the opinion". The plugin described this way is "What If the Odds-Maker Built This", which Lex from SigmaStudioz made.